Midway through porting an old billing codebase, a Claude Haiku 4.5 agent has built up a very long history in a single session. The software shop that runs it uses self-hosted Claude Managed Agents 0.20.0 and intends to go back to 0.16.x over the weekend, expecting the port to resume on Monday.

It may not resume. On 0.16.x or earlier, a Claude Haiku 4.5 session with more than 200,000 tokens of history ends permanently at its next turn. If the porting session is past that size, its first turn after the rollback would end it for good.

The shop should let the agent complete the port, along with any other needed task in a long Claude Haiku 4.5 session, while 0.20.0 is still running. Only then does it return to 0.16.x. This limit concerns 0.16.x and earlier releases.